**The `"hooks"` key in Claude Code settings files**

The `"hooks"` key is where Claude Code reads hook definitions from a settings file such as `settings.json`. User and project configuration have no standalone hooks file, so a hook written in a file of its own won't show up when you run `/hooks`, the command that lists active hook configurations. Moving the definition under `"hooks"` in a settings file removes this cause. Plugins are the one exception, since only plugins load a separate `hooks/hooks.json`.